**A saved file is readable only by you, or marked as downloaded**

You might notice that other users on a Linux or macOS machine cannot read a file Claude Code saved, or that Windows or macOS flags it as downloaded. Both effects date from version 2.1.347 (December 14, 2026) and occur while you are signed in to Claude. They apply to one category: files that Claude saves from connectors and the web.